Users who can't add files to a project in Claude Desktop 20.24353.0 or later on third-party (3P) may be working under an allowlist with no usable storage location. When `~/Claude/Projects` is not listed, the app looks for a listed folder inside the user's home folder to hold project files, and it passes over certain kinds, code repositories and Dropbox folders among them. With nothing usable left, adding files is not possible. The list to review is `allowedWorkspaceFolders` in the managed configuration.